**Q: I'd like to inject an operator instruction partway through a Claude conversation using a system-role message. Which beta header do I turn on in the TypeScript SDK?**

None. Mid-conversation system messages in the Claude API need no beta header and use the regular `client.messages.create`. The condition is on the model, which must support the feature; unsupported models return a 400.

```typescript
const response = await client.messages.create({
  model: MODEL_ID, // must support mid-conversation system messages
  max_tokens: 16000,
  system: [
    { type: "text", text: STABLE_SYSTEM, cache_control: { type: "ephemeral" } },
  ],
  messages: [
    ...history,
    { role: "user", content: userMessage },
    { role: "system", content: "Terse mode enabled - keep responses under 40 words." },
  ],
});
```

`STABLE_SYSTEM` is your unchanging system prompt, marked for prompt caching with `cache_control`. `history` holds earlier turns and `userMessage` is the newest user input. The system entry follows that user message and closes the array, which is a permitted position.